A product manager for a travel-accessories shop has two worries about the store's chat assistant. One is that it might keep looking things up and never answer. The other is where its written reply will sit relative to the cards and suggestion buttons on screen.

In Anthropic's commerce-agents repository, the `shopping_agent_runtime` package runs a turn in rounds and bounds them with `max_tool_iterations`. After that many rounds, the last round runs without tools, so the model cannot make another call in it.

The order of output is also fixed: the reply's text is the turn's last round, and it comes after the components and the chips. A layout should expect the components and chips first and the text afterward. A model before 5.5 gets a different loop, in which the turn ends on its chips.